A notice containing the words "a summary written while you were away" can appear in the VS Code extension or in the Code tab of Claude Desktop. It means that the conversation, at 200K tokens or more, was left idle for about an hour and was summarized during that time. If the prompt cache has expired, the next message sends that summary in place of the whole conversation. The feature responsible for the notice is idle compaction.